**A teammate approved a Claude Managed Agents tool call from another client, but my prompt is still on screen. How do I close it?**

Give each step its own `AbortController` and abort the ones no longer needed. In Anthropic's TypeScript reference custom tool loop, every step (confirming or running) is a task keyed by step name plus call ID, so calls are answered side by side. After each event the loop recomputes the needed steps and cancels the rest:

```typescript
for (const [key, task] of tasks) {
  if (!steps.has(key)) task.abort();
}
```

`tasks` maps keys to controllers, and `steps` holds the work currently required. Once the teammate's confirmation is processed, the confirm step disappears and its signal aborts. Your `approvedByUser` and `callTool` functions receive that `AbortSignal` and should stop when it fires.